Adding context to a language model through the Model Context Protocol (MCP) starts on the server side. An MCP server supplies the basic building blocks for that purpose, and those blocks make rich interactions possible among clients, servers, and language models. Version 2026-07-28 of the MCP specification calls these server-provided building blocks primitives, a term that covers Prompts, Resources, and Tools.